The certificate-renewal CronJob in Anthropic's MCP tunnel Helm chart (Claude Platform, research preview) runs daily when the chart uses programmatic access, renewing the server certificate as needed. It has a ServiceAccount separate from the setup component's. Renewal happens locally without calling the Tunnels API, so the job needs only Kubernetes RBAC, which the chart grants. The Workload Identity Federation rule does not have to cover it.